**How to turn on threshold compaction with the Python SDK**

Threshold compaction makes the Claude API summarize older context automatically once a conversation's input reaches a token threshold. In the Messages API it is off until requested, and it is in beta. These steps enable it for Claude Opus 5.6.

First, call the beta Messages method and pass the beta header `compact-2026-01-12`. Second, add the `compact_20260112` strategy to `context_management.edits`. With nothing else configured, compaction begins at 150,000 input tokens. Third, choose `max_tokens` with the summary in mind: Claude Opus 5.6 writes long summaries, so 16,000 is the lowest value to use on that model.

```python
client = anthropic.Anthropic()

messages = [{"role": "user", "content": "Help me build a website"}]

response = client.beta.messages.create(
    betas=["compact-2026-01-12"],
    model="claude-opus-5-6",
    max_tokens=16000,
    messages=messages,
    context_management={"edits": [{"type": "compact_20260112"}]},
)

messages.append({"role": "assistant", "content": response.content})
```

The last line is the fourth step. It stores the whole of `response.content` as the assistant turn, which preserves any `compaction` block, the content block that holds the summary. When that block goes back in a later request, the API discards the content blocks ahead of it and resumes from the summary.

The two identifiers are spelled differently: the header uses hyphens (`compact-2026-01-12`), and the edit type uses an underscore and an unbroken date (`compact_20260112`). If Claude Opus 5.6 runs at the `xhigh` or `max` effort level, raise `max_tokens` to 64,000 or more and stream the response.